`templates/viewer.html` is a template file included with the algorithmic-art skill in Anthropic's anthropics/skills GitHub repository. The skill, which guides Claude in making p5.js generative art, labels it the "REQUIRED STARTING POINT" for all HTML artifacts. The file serves as the foundation and contains the exact structure and Anthropic branding that the artifacts use. Extensive comments inside it mark exactly which parts to keep and which to replace.